A self-hosted Claude Managed Agents server, which is not the same thing as a self-hosted sandbox, is a place to leave async tools off. Async tools are the session option that lets an agent keep working while its tool calls run. This kind of server does not include the `async_tools` field in its session responses, and an attempt to read the field there throws an error in the Java, C# and PHP SDKs.